**Dropping eval cases that never change**

A case that passes every time, or fails every time, reveals nothing between iteration rounds of a Claude eval, yet it still costs tokens. Pilot-run data shows which cases are more useful: those with score variance across repetitions, distance from the median, or disagreement from the judge (the grading model). Ranking on these signals and retaining the top K is called trimming to the discriminating cases.